**Proving that your back end started an approval**

A customer's approval in Claude Platform's Linked billing beta has to trace back to your back end. A random secret, generated as soon as the customer clicks the link button, provides that proof. A second value generated at the same moment is later matched against the callback, showing that the same browser came back. Keep the pair server side, associated with the customer's record and the browser session. The secret is the PKCE code verifier, and its companion is `state`.